The support lead at an online furniture shop wants to know whether moving her ticket bot to a newer model will lower the bill if she leaves its old prompts untouched. Anthropic tested this in "Reducing cost and improving performance with Claude Platform" (Lance Martin, September 8, 2026, later updated for Opus 5.5). The team took a clean customer support prompt and planted one anti-pattern at a time, meaning an instruction or setting that hobbles frontier models, which gave six legacy prompts. Running them on Opus 5.5 instead of Opus 4.8, with only the model ID changed, reduced cost by around 18%. Anthropic's explanation is pricing: Opus 5.5's input tokens and prompt cache reads are cheaper than Opus 4.8's. A cache read happens when Claude reuses the saved processing of a repeated prompt prefix instead of recomputing it.